**Two access problems that produce the same "not found"**

A role change and a missing scope look identical on the Claude API when the Anthropic Terraform provider asks about service accounts, workspace service accounts or federation resources. In the first case, someone is no longer an organization admin though their login still has `org:admin`. In the second, a login or federation profile doesn't have that scope. Both are answered with "not found". Only an API key is refused plainly.